Picture a Claude model working through a code change, where it reaches a choice between two designs that is hard to call. It passes that decision to a second model. The model carrying out the task is the executor, the model that is consulted is the advisor, and the handoff of the difficult choice is an escalation. On Claude Platform this is the executor-advisor pattern, a common way to pair lower-cost and frontier models so that the cheaper rate covers most tokens.